**Telling two 404 errors apart on a threaded request**

An HTTP 404 status alone doesn't show what went wrong with a request that continues a message thread on the Claude API (beta, `message-threads-2026-08-12`). The model name might not exist, or the API might be unable to carry on the stored conversation. Before resending the full history as a replay, inspect `error.details.error_code`. A thread that can't be continued is reported there, with no explanation of the specific cause, as `thread_not_found`.